**Q: Each session gets its own container, so anything my agent figures out about our codebase seems to need rediscovering next time. What's the supported fix?**

Use a memory store. It is the Claude Managed Agents (beta) mechanism for persistent memory across sessions, and you attach it to a session through the `memory_store` session resource. Stores support preconditions, versions and redaction.

Watch the beta headers if you set them by hand. Calls to `client.beta.memory_stores.*` use `agent-memory-2026-07-22`, which the SDK adds automatically; sending `managed-agents-2026-04-01` alongside it on a memory store request returns a 400. Attaching a store to a session counts as a session call, so that step still uses `managed-agents-2026-04-01`. On a self-hosted sandbox, the SDK worker syncs a local copy of the store.